**Code review: a restart runbook for self-hosted Claude Managed Agents on Docker Compose**

The submitted runbook covers the last stage of full-disk recovery, after a session volume has been deleted. The team's stack uses an extra file, `docker-compose.egress.yml`, and a custom project name. The draft was:

```bash
docker compose up -d
```

**Comment 1: the terminal isn't prepared.** If `ANTHROPIC_BASE_URL`, `ANTHROPIC_API_KEY` or `ANTHROPIC_AUTH_TOKEN` is set, Compose hands the values to the server, and the server makes its model calls with them. Unset all three first.

**Comment 2: the extra file and project name are missing.** With extra Compose files, `COMPOSE_FILE` must list all of them, counting `docker-compose.yml` and any `docker-compose.override.yml`. The custom project name goes in `COMPOSE_PROJECT_NAME`.

**Comment 3: PostgreSQL needs its own restart** before the stack starts. Revised version, run from the Compose directory:

```bash
unset ANTHROPIC_BASE_URL ANTHROPIC_API_KEY ANTHROPIC_AUTH_TOKEN
export COMPOSE_FILE=docker-compose.yml:docker-compose.egress.yml
export COMPOSE_PROJECT_NAME=<project>
docker compose restart postgres
docker compose up -d
```

**Comment 4: the runbook ends too early.** When an agent's command caused the full disk, that command can run a second time. Add a step to interrupt its session right away, followed by one to free more disk space.

**Comment 5: mind the opposite rule for client calls.** `ANTHROPIC_BASE_URL` should be unset where Compose commands run, but cURL samples depend on it. Anyone adapting a sample has to write `$ANTHROPIC_BASE_URL` where it says `https://api.anthropic.com`, or the credential goes to Anthropic.